# Worked example: reviewing what an agent remembered

A support agent built on Claude Managed Agents reads customer prompts and saves notes to a memory store, the beta feature that persists text documents (memories) between sessions. The store was attached with the default `read_write` access. Customer prompts are untrusted input, so a successful prompt injection could plant malicious content that subsequent sessions treat as trusted. The team builds a review step on the memory store API, which supports review workflows, correcting bad memories and seeding stores ahead of any session.

First, the reviewer lists everything with the Python SDK:

```python
page = client.beta.memory_stores.memories.list(
    store.id,
    path_prefix="/",
)
for item in page.data:
    print(item.type, item.path)
```

Results arrive in a stable order chosen by the server. Because `depth` is omitted, the call covers the whole subtree, exactly as `0` would.

Suppose the store holds `/notes/todo.md` and `/notes-archive/todo.md`. To look at current notes alone, the reviewer narrows the request:

```python
page = client.beta.memory_stores.memories.list(
    store.id,
    path_prefix="/notes/",
    depth=1,
)
```

The trailing slash on `path_prefix` is required. Matching is by complete path segment, so `/notes/todo.md` is returned and the archived file is not. Setting `depth` to `1` restricts the result to direct children of `/notes/`. A value such as `2` would return a `400` error.

To see how a suspicious note was written, the reviewer turns to the session's event stream. Where the store is mounted in the sandbox, the agent's reads and writes are recorded there as ordinary `agent.tool_use` and `agent.tool_result` events from the tool that accessed the mount.